A CVE or protocol vulnerability, a maintainer discussion or code of conduct matter, or coordination that calls for an immediate and focused response may be handled away from public view in the Model Context Protocol (MCP) community. Even then, every technical or governance decision has to end up recorded publicly in GitHub. The place reserved for these cases is a private channel on the MCP Discord server, which SEP-994, dated 2025-07-17, treats as an exception.